**New here. My code replaces turns 1–30 with a short recap and keeps the last five. What do I do with the thinking blocks in those five?**

Pick one of two options. Those blocks were produced against the original history, and the Claude API's preserved-thinking check requires the conversation before a replayed `thinking` block to be unchanged. Either remove the thinking blocks from the turns you keep, or send the `thinking-binding-controls-2026-08-01` beta with this inside `thinking`:

```json
"block_binding": {"prefix_mismatch_behavior": "drop_block"}
```

You may have read that `drop_block` is only a stopgap. That warning targets leaving it on to mask an edit your code keeps making. A planned drop after your own summary is one of its documented uses. The same choice applies when you cut older turns without summarizing.